Forecasting, variance, close and consolidations are the four kinds of finance work across which Anthropic says controllership and financial planning and analysis (FP&A) teams are putting Claude Cowork to use. One of those groups is the finance team inside Anthropic itself. Anyone who wants to see how these teams apply Cowork to such tasks can watch Anthropic's webinar on the subject, which is available on demand under the title "How finance teams use Claude Cowork".